**I'm new to this and wondering what the smaller model actually hands back in the Haiku sub-agent cookbook example. Is it just a loose pile of numbers?**

It is more organized than that. In the sample output of the Claude Cookbook recipe "Using Haiku as a sub-agent", Claude Haiku 5.5 extracts data from Apple's FY2023 quarterly statements and returns structured Markdown reports that share numbered sections:

1. Document Identification
2. Total Net Sales for the Quarter
3. Net Sales by Category
4. Net Sales by Reportable Segment
5. Key Contributors to Changes in Net Sales
6. Supplementary Context

As an example, the Q2 FY2023 report opens with Document Identification, which gives the document type and the fiscal quarter covered, ended April 1, 2023, before moving on to the sales figures.